# How configuration shapes the model picker in Claude Desktop on 3P

Claude Desktop on third-party (3P) builds the model picker in the Claude and Code tabs from the administrator's configuration. Three things follow from that configuration: which models appear in the picker, which model and effort level a new conversation begins with, and which effort levels users are allowed to select. The keys for all three are under **Models** in the in-app configuration window.

## The model list

The `inferenceModels` key holds the models on offer. Providers name the same model differently, so every entry has to carry the exact ID that your provider expects. Amazon Bedrock takes `us.anthropic.claude-sonnet-5`, while Google Cloud's Agent Platform takes `claude-sonnet-5`.

Position matters. Whichever entry comes first is the default model, and new chats, tasks, and Code sessions begin on it until a user selects a different one.

## Two ways to write an entry

An entry can be a plain model ID string, or an object whose `name` field holds the ID. All other fields of the object are optional. This Amazon Bedrock list uses both forms:

```json
{
  "inferenceModels": [
    "us.anthropic.claude-sonnet-5",
    { "name": "us.anthropic.claude-opus-5" }
  ]
}
```

Here `us.anthropic.claude-sonnet-5` is the default because it is listed first.

The object form gives room for five optional fields that change how the picker shows a model: `labelOverride`, `supports1m`, `prefer1m`, `behavesAs`, and `supportsFastMode`. The last of these concerns Code sessions. With `supportsFastMode: true` on an entry, users can turn on fast mode for that model when they work in a Code session.